**Tracing changes to a project's contents**

The recipe binder in a bakery chain's Claude project now shows different quantities, and a supplier sheet has vanished. Training lead Inès asks the company's developer what happened.

The Compliance API tracks documents and files in Claude projects under separate activity types.

- Documents: `claude_project_document_uploaded`, `claude_project_document_viewed`, `claude_project_document_updated`, `claude_project_document_deleted`, `claude_project_document_access_failed` and `claude_project_document_deletion_failed`.
- Files: `claude_project_file_uploaded`, `claude_project_file_deleted`, `claude_project_file_access_failed` and `claude_project_file_deletion_failed`.

`claude_project_document_updated` means that a document's content was replaced in place, which fits the altered binder. The supplier sheet could have been either a document or a file, so the developer asks for both deletion types too:

```http
GET /v1/compliance/activities?activity_types[]=claude_project_document_updated&activity_types[]=claude_project_document_deleted&activity_types[]=claude_project_file_deleted
```